**`text_editor_20250728`**

`text_editor_20250728` is the `type` value of the Claude API text editor tool for Claude 4 and later models. The tool lets Claude view, create and edit text files by sending commands that the developer's application runs. In a Messages API request, this type is paired with the name `str_replace_based_edit_tool` in an entry of the `tools` list:

```json
{"type": "text_editor_20250728", "name": "str_replace_based_edit_tool"}
```